While reading the code of the Claude for Manufacturing plugin (anthropics/claude-plugins-official), a software architect asks why the format of the data passed between two skills is written in a third place. It would seem tidier to describe the output inside the skill that produces it.

The plugin's contracts README explains the choice. Its handoff contracts, the files in `shared/contracts/` that define what one skill emits and another consumes, are kept as their own artifacts, separate from both the producing skill and the consuming skill. The stated reason is that a contract owned by its producer drifts toward whatever the producer found convenient, and the consumer discovers the drift in production. So the downtime record, for example, lives in `downtime-record.md` rather than inside `breakdown-diagnosis`, which emits it, or `daily-production-report`, which reads it.